A real-estate assistant shows a checkmark beside each lookup Claude performs. Its developer wants a spinner for lookups still waiting and is hunting for a "pending" field in the response.

The Claude API provides no such marker. When Claude calls a server tool, which Anthropic runs, in parallel with a client tool that the app runs, the server call waits for the client results and the response stops with `stop_reason: "tool_use"`. The waiting state is detected by matching IDs: find any `server_tool_use` block whose `id` does not appear as the `tool_use_id` of a result block in that response. An `mcp_tool_use` block from the MCP connector behaves the same way, so the check should cover it too.

Unmatched calls get the spinner. Server calls whose result block is already in the same response are complete, get the checkmark, and need nothing from the app.